`load_reason` is an input field that Claude Code passes to `InstructionsLoaded` hooks, and it explains why an instruction file such as `CLAUDE.md` was loaded. It takes one of five values: `"session_start"`, `"nested_traversal"`, `"path_glob_match"`, `"include"`, or `"compact"`. The `"compact"` value fires when instruction files are loaded again after a compaction event.

```json
{
  "hook_event_name": "InstructionsLoaded",
  "file_path": "/Users/my-project/CLAUDE.md",
  "memory_type": "Project",
  "load_reason": "session_start"
}
```